**Does Anthropic's car insurance chatbot example for Claude keep its product descriptions in one block, or one per product?**

One per product. Anthropic's customer support agent guide builds a Python bot for Acme Insurance, and its `config.py` holds each product's knowledge in its own string constant. Standard auto coverage goes in `STATIC_CAR_INSURANCE`, and electric vehicle coverage goes in `STATIC_ELECTRIC_CAR_INSURANCE`. The text inside each constant opens with a `<static_context>` XML tag and ends with the closing tag. A shortened version looks like this:

```python
STATIC_ELECTRIC_CAR_INSURANCE = """
<static_context>
Electric Car Insurance:
- Safeguarding expensive battery systems
- Covering home charging equipment
</static_context>
"""
```

Writing the prompt in parts also makes debugging easier, because you can adjust the electric vehicle text quickly without reworking the other pieces.